# Side by side: a blocked scan during pipeline setup and at a new build

A release pipeline built on the Claude Platform Plugins API uploads plugin versions, checks each content scan, and then selects the served version that members receive. The response to a blocked scan depends on the stage.

| | During setup | At a new build |
| --- | --- | --- |
| Pinned? | Possibly not yet | Yes |
| Effect on members | An upload to an unpinned plugin can cost them the plugin | They keep the served version |
| How to recheck | Repeat the step **Check the scan of the version you want served** | In a later run, skip the upload and start at **Check the new version's scan** with the ID you kept |
| How to upload | Follow the ordered cases below | Upload as the next build |
| When checking ends | When setup is complete, or when you escalate to support | After a later build is promoted |

**Moving to another version during setup.** Take the first case that fits:

1. A different stored version already holds the content you want served. Check that version's scan.
2. The plugin is unpinned and the scan does not withhold its served version. Finish setup with the served version, then send the new version through the steps for a new build.
3. Neither applies. Upload a new version and check its scan.

**Rules shared by both stages.** A scan that reads `processing` is never a reason to upload identical files. Check later, and contact support if it has not moved after you have reached your own time limit several times. The pipeline also cannot ask whether content scanning is enabled, since no API field shows it. It should assume scanning is on unless you know otherwise. With scanning off, a scan normally blocks nothing, but the stored result applies once scanning is turned on.